# Worked example: a child thread asks for sign-in on Amazon Bedrock

In a Managed Agents session on Amazon Bedrock (beta), a child thread calls a tool, and the MCP server needs the person to sign in first. MCP calls this an elicitation. The primary thread's stream shows this event (some fields omitted):

```json
{
  "type": "agent.mcp_elicitation",
  "id": "sevt_01ABCDEFGHJKLMNPQRSTUVWX",
  "mcp_server_name": "tickets",
  "mcp_tool_use_id": "sevt_01abcdefghijkmnopqrstuvw",
  "session_thread_id": "sthr_01123456789ABCDEFGHJKLMN"
}
```

The child's own stream holds a second copy with the identical `id` and a null `session_thread_id`. That field is filled only on the primary stream's copy of a child's event, and it is also null when the primary thread made the call. The application notices the repeated `id` and prompts once.

To name the tool, the application searches for the `agent.mcp_tool_use` event `sevt_01abcdefghijkmnopqrstuvw`. It is missing from the primary stream, which can happen for a child's call, so the application looks in the stream of the thread that `session_thread_id` names. The name `tickets` refers to an `mcp_servers` entry on that thread's agent.

After the person finishes, the application sends one `user.mcp_elicitation_response`. The send-events response echoes it with `processed_at` null, which is always so there and which happens even for answers the service does not apply. The event list contains only the applied answer, so the application checks the list.

Later the child hits a transient error and emits `session.thread_status_rescheduled` while it retries automatically. When it ends, `session.thread_status_terminated` signals that it accepts no further input. Both events appear on the child's stream and are cross-posted to the primary one.